A release coordinator named Inés wants a single document to paste into her team's release ticket. It has to show who is shipping what and on which day, and it should follow the order in which the work happens.

The `/deploy-checklist` skill in Anthropic's Engineering plugin (from the knowledge-work-plugins repository) produces Markdown in that shape. The header carries the service or release name, the date and the deployer. Four sections follow:

```markdown
## Deploy Checklist: [Service/Release]
**Date:** [Date] | **Deployer:** [Name]

### Pre-Deploy
### Deploy
### Post-Deploy
### Rollback Triggers
```

The first three sections contain checkbox items covering the time before, during and after the release. Rollback Triggers is a plain list of conditions that call for undoing it. Inés gets the document by running `/deploy-checklist` with the release name.